A recruiting agency's developer is building a two-step screen: first a list of Claude costs for every project, then a drill-down into whichever ones a manager ticks. He isn't sure where the identifiers for the second step should come from.

The Usage and Cost Analytics API covers both steps, in beta under the header `analytics-usage-cost-2026-08-24`. The first request groups by project and returns one row for each:

```
group_by[]=claude_project_id
```

Each row carries a `claude_project_id` (Java `claudeProjectId`; PHP `claudeProjectID`; C# and Go `ClaudeProjectID`). The screen stores those IDs and sends the ticked ones in the second request, which keeps only the named projects:

```
claude_project_ids[]=claude_proj_...
```

An upgraded project needs extra care, since filtering for it takes one `claude_project_ids[]` entry for each of its IDs.